A passkey, a Google login, a GitHub login or a company's single sign-on are the four ways to sign in to Emem, a Claude marketplace plugin that provides memory for AI agents. Its listing places this step at connection time, telling the user, "You sign in when you connect." Someone with a GitHub account, for example, can choose that method on connecting to Emem.